A developer at a hotel group must get a lobby kiosk signed in to Zoom, and the machine has no browser. He has never worked with Zoom authentication. The Zoom plugin's zoom-oauth skill matches four flows to uses: S2S (Server-to-Server) for backend automation, User for SaaS apps, Device for no-browser hardware such as TVs and kiosks, and Chatbot. Mobile apps and single-page apps (SPAs) use PKCE, Proof Key for Code Exchange. His kiosk fits Device, shown in `examples/device-flow.md`. For newcomers the skill sets an order: run preflight checks in `RUNBOOK.md`, choose a flow, understand the token lifecycle (refresh token rotation is a common pitfall), implement the flow, fix redirect URI issues, implement token refresh, and troubleshoot errors in the 4700-4741 range.